**Idle timeout and multi-stream loading in the Zoom Video SDK for Windows**

Forty minutes is the default session idle timeout in the Zoom Video SDK for Windows, and a value of 0 turns the timeout off entirely. The field that controls it is `sessionIdleTimeoutMins`. Automatic loading of multiple streams is a separate boolean, whose identifier has two letters swapped: `autoLoadMutliStream`. Both are members of the join structure `ZoomVideoSDKSessionContext`, as given in the API reference of the partner-built Zoom plugin in Anthropic's knowledge-work-plugins repository.